**Admin API keys in the Anthropic PHP SDK**

Admin API keys became manageable through the Anthropic PHP SDK in version 1.21.0 (2026-12-14), which added reading, updating, deleting and listing them. That release also added filtering of the API key list by type and by principal, and the `key_type` field. Deletion did not last: version 1.24.0 (2026-12-21) removed the endpoint that deletes Admin API keys.